What happens after the Claude API refuses a request if the caller configured nothing extra? The request simply stops, and the response reports a `stopReason` of `'refusal'` in the Anthropic PHP SDK. No second model is tried automatically. A developer who wants the refused request handed to a different model has to ask for that behavior explicitly, because refusal fallbacks are an opt-in feature.